**Doesn't Legacy ZDR apply to every Claude model?**

*Our organization has a legacy zero data retention arrangement, and I believed any model would work under it. After I changed only the model name, the Claude API started returning 400.*

Coverage is not universal. Some Claude models require 30-day data retention. If your legacy zero data retention (Legacy ZDR) arrangement doesn't cover the model you call, the Claude API responds with a 400 `invalid_request_error`:

```text
In order to access this model, your organization or workspace must have data retention enabled.
```

If your message matches, the cause is the retention requirement of the model you switched to. Claude Mythos models are an exception in how they report it: they return a 404 `not_found_error` instead. Claude Opus 5.5 is an example of a model that doesn't require data retention.